**I've mostly worked on devices and I'm now drafting a drug protocol with Anthropic's clinical-trial-protocol skill. What FDA steps and reporting deadlines does it lay out for drugs?**

For drug studies under 21 CFR 312, the skill's Section 10.6 guidance calls for an investigational new drug (IND) submission to FDA. The review lasts 30 days, and the study may proceed if there is no hold. Institutional review board (IRB) approval and informed consent under 21 CFR 50 are also required. The guidance gives two safety reporting deadlines: 15 days for unexpected related serious adverse events (SAEs) and 7 days for fatal or life-threatening ones. Annual reports cover safety, progress, amendments and updates to the investigator's brochure (IB).